# Team conventions for a shared Anthropic Python SDK client

Many modules in an application often import the same `Anthropic` client for Claude API calls. These example conventions keep one module's needs from changing everyone's behavior.

**Convention 1: constructor arguments are for defaults everyone wants.** A `timeout` or `max_retries` given to `Anthropic(...)` applies to all requests. A module with special needs uses `with_options(...)`, which overrides the setting for one request:

```python
client.with_options(max_retries=5).messages.create(
    max_tokens=1024,
    messages=[{"role": "user", "content": "Hello, Claude"}],
    model="claude-opus-5-6",
)
```

`client.with_options(timeout=5.0).messages.create(...)` does the same for the timeout.

**Convention 2: adjust stream patience on the streaming call.** By default, a started stream fails once it has gone 5 minutes with no data. Pass `timeout` to `client.with_options()` for that streaming request to change the limit, or pass `None` to have none. Putting the value on the shared client has a wider effect, since it alters the limit for non-streaming requests as well.

**Convention 3: leave `anthropic-version` alone unless an override is needed.** The SDK sends this header without being asked, set to the API version for the SDK's major version. Overriding default headers might lead to incorrect types and other unexpected or undefined behavior in the SDK.

**Convention 4: state the scope of any header override.** The two scopes use different argument names:

- All requests: `Anthropic(default_headers={"anthropic-version": "My-Custom-Value"})`
- One call: `extra_headers={"anthropic-version": "My-Custom-Value"}`, passed to a method such as `client.messages.with_raw_response.create(...)`

The narrower scope affects fewer requests, but the warning in Convention 3 applies to it equally.